**Q: Claude really does need Google Kubernetes Engine for its work in our Slack channel, but Claude Tag refuses those requests. How do I let them through?**

Google Kubernetes Engine is one of the services that **Block requests that mint new credentials** refuses entirely (current behavior, may change). That setting is on by default for Google Cloud identities in Claude Tag's federated agent access. To let Claude use a refused service:

1. Remove the identity in the **Cloud roles** table.
2. Connect it again with the **Block requests that mint new credentials** checkbox cleared.
3. Rely on IAM alone to limit what Claude can do.

The new connection has no **Path prefixes** limits until you set them again, so restore any that you had.